**Which Claude plans can connect with a fixed API key or token?**

Customers on Free, Pro, Max, Ultra, Team, and Enterprise plans can all add a remote MCP server to Claude by URL and authenticate to it with a fixed API key or token in place of OAuth. A developer whose server relies on a fixed credential can therefore serve customers on any of those six plans. The custom connector feature that covers this case is request header authentication, named `static_headers`.